**Which field in the Messages response tells me whether the customer or we got charged?**

None does. With Linked billing (the beta feature of Claude Platform OAuth apps that bills Claude API requests to a customer's Claude organization), a billed request that succeeds returns an ordinary response with no indication of the payer. To verify who paid, look at the bill in the Claude Console. On the customer's side, the Linked platforms page shows your app's spend, and members of that organization with the Admin or Billing role can open it. On your side, the User profiles page counts a customer-paid request under **Requests** and **Tokens** while leaving it out of **Your spend**.